`claude_artifact_invite_revoked` is a Compliance API activity type listed by `GET /v1/compliance/activities`. It records a member withdrawing an invitation to a Claude artifact for someone outside the organization, which removes any access the invitation had granted. The record belongs to the artifact owner's organization, and the withdrawing member is its actor. `role` gives the access level the invitation had granted, for example `reader`. `invitee_user_id` holds the tagged user ID of the outside account that had accepted, and it is absent if the withdrawal came before anyone accepted.